An underwriter knows that an applicant's story often matters as much as the balance sheet, yet her risk model accepts only figures. She wonders how the story could reach the model.

Pacific Community Ventures (PCV), a community lender, designed its planned underwriting co-pilot for this gap. PCV's predictive credit risk classifier only reads numbers, while underwriters balance financial indicators with qualitative signals. Without Claude, an applicant might go through three or four rounds of phone calls while an underwriter builds an evidence base.

In the design, Claude will read loan applications through the API, pull out the qualitative information that underwriters rely on, then tag and quantify it to feed the classifier. At the time of the Claude case study on PCV, the team was starting with the backlog, running Claude over historical applications. Every new application was to follow.